To tell failures apart, the developer of a car-dealership lead responder converts every error to a string and searches it for words like "key" or "limit". The on-call dashboard still labels many incidents "unknown".

The Anthropic Python SDK raises a distinct exception class for each kind of Claude API failure, so `except` clauses can do the sorting:

| Exception | Meaning |
|---|---|
| `anthropic.BadRequestError` | Bad request, with details in `e.message` |
| `anthropic.AuthenticationError` | Invalid API key |
| `anthropic.PermissionDeniedError` | API key lacks required permissions |
| `anthropic.NotFoundError` | Invalid model or endpoint |
| `anthropic.RateLimitError` | Rate limited |
| `anthropic.APIStatusError` | General API status error |
| `anthropic.APIConnectionError` | Network error |

```python
try:
    response = client.messages.create(...)
except anthropic.AuthenticationError:
    print("Invalid API key")
except anthropic.NotFoundError:
    print("Invalid model or endpoint")
```

Each class maps to one dashboard label, so a wrong key and a mistyped model name are reported as different incidents.